Wanting the Hosted on Azure option on Microsoft Foundry narrows the choice between the two 5.6 Claude models to one. Claude Opus 5.6 drops out, as its sole Foundry option is Hosted on Anthropic. The other model can be deployed either as Hosted on Azure or as Hosted on Anthropic, and that model is Claude Sonnet 5.6.